Two cents per attempt separated a working model that had advice from the same model without it: $1.36 USD against $1.38 USD. The advice itself cost $1.55 USD per attempt, so nearly all of it was added spend. In both cases the working model, or executor, was Claude Opus 5.5 at `high` effort, solving repository tasks on Anthropic's internal agentic-coding benchmark in September 2026. The model it consulted in the paired runs, the advisor, was Claude Fable 5.1.